**The hello exchange in the srt-proxy decider protocol**

The hello opens the link between `srt-proxy`, Anthropic Sandbox Runtime's standalone proxy, and its decider process. The proxy speaks first, with exactly:

```json
{ "t": "hello", "proto": 1 }
```

The decider replies with the same version and two egress lists, and nothing else:

```json
{
  "t": "hello",
  "proto": 1,
  "allowedDomains": ["api.example.com", "*.example.org"],
  "deniedDomains": []
}
```

Entries are lower-case DNS names, `*.` wildcards of two labels or more, or IP literals, each with an optional `:port`. A CONNECT to a host outside the lists, or on the denied list, gets 403 without the decider being asked.